**Q: If an app that embeds Claude Code supplies a masked credential file entry, could it get the real secret injected into requests, or weaken a mask we already defined for that file?**

It can do neither. For a file entry with `mode: mask` under `sandbox.credentials` that comes from parent settings (the settings a host app passes when starting Claude Code), Claude Code forwards a sentinel-only version. The entry becomes a whole-file mask whose `injectHosts` list is empty, so on every platform the proxy never swaps in the real value for that parent-supplied entry. Claude Code also removes all structured-masking fields. As a result, an extract pattern from the parent can't take the place of a stricter mask that a different source sets for the same path.